Aiko is writing a thin HTTP wrapper for her hospital software team's internal tooling. One function adds an automated account to a workspace, and she is deciding which header arguments to mark as required in its signature.

For the Claude API's beta Create Service Account Workspace Member endpoint, `POST /v1/organizations/workspaces/{workspace_id}/service_accounts`, two Anthropic headers are accepted and both are optional. The `anthropic-version` header is a string, for example `anthropic-version: 2026-10-21`. The `anthropic-beta` header is an array of `AnthropicBeta` values. Aiko models the first as an optional string and the second as an optional list. Authentication is a separate matter and is required: the request needs an OAuth access token with the `org:admin` scope, from `ant auth login --scope org:admin` or a workload identity federation rule. Admin API keys are not accepted.